Two listings cover all four of Anthropic's Claude add-ins for Microsoft 365: Excel, PowerPoint, and Word share one, while Outlook has its own. An admin who wants the add-ins for both documents and email therefore uses both listings. As Anthropic explained on December 16, 2026, admins can install them from the Microsoft 365 admin center.